**Q: How can I tell Claude actually saw my Slack message? Also, my coworker has a Stop button and I don't.**

Look at the bottom of the thread. A working indicator there means Claude Tag picked up your message. The indicator looks different depending on where you asked. In a channel thread it carries a **Stop** button that halts Claude partway through a reply. In a direct message (DM) it reads "is thinking…", and a DM has no **Stop** button at all. The likely explanation for the difference is that your coworker was working in a channel thread while you were messaging Claude in a DM. In both places the indicator is your confirmation that Claude has the request.